**Q: Isn't the Claude API server timeout an hour? I'm budgeting 45-minute `claude-opus-5-5` requests on Claude Models on Google Cloud (Anthropic managed) and counting on Resumable Messages to hand me a token if they run long.**

With default settings, that budget is risky. The server timeout, meaning how long the API works on one request, does default to 60 minutes. On Claude Models on Google Cloud (Anthropic managed), though, a request can end after 30 minutes. That happens before the default timeout arrives, and a request that ends this way carries no resumption token, which is the value you would send to continue the turn.

Resumable Messages is in beta (header `resumption-2026-10-08`). Send that header and set `server_timeout_minutes` between 15 and 29 so the turn can pause before the 30-minute point.